**Versine: Everyday Payments from Within Claude**

Versine is a plugin listed on the Claude marketplace. It lets a person send money to friends, request money from them and split money with them without leaving Claude. Its listing attaches one condition to all of this: every payment is approved by the user in the Versine app.

The plugin is meant for everyday money among people the user already knows. The Versine listing gives three examples of that kind of use. One is settling up after dinner, another is asking a friend to pay the user back, and the third is setting up a payment that repeats every month.

Work is divided between Claude and the account holder. On Claude's side, the plugin makes it possible to check the user's balance and recent activity, find a contact, and draft either a payment or a request. A draft does not move money. According to the listing, nothing leaves the account until the user reviews it and approves it with their passkey, and that step takes place in the Versine app.

A second control covers the scope of Claude's role. Users choose what Claude may do through fine-grained permissions, which are set from the Versine app settings. The app therefore holds both of the controls that the listing describes: the permissions that define what Claude is allowed to do, and the passkey approval that must come before any money leaves the account.